To record a team decision, rule or fact under a name while keeping its earlier values in history, a team using the KoalaFix shared memory connector calls `remember`. Confirming a stored fact is a separate job. Marking that the fact's source still holds, or entering the new value, is handled by `verify`. Both are among the ten tools of KoalaFix, which is listed in the Claude marketplace.